**Q: The claim says "channel" and the match looks clean to me. Why would `/claim-chart` hold back from marking it `literal`?**

When a patent claim element recites a structural noun with a common cognate (a near-synonym, such as "passage") in the field's prior art, the claude-for-legal `/claim-chart` skill has Claude default the row to `literal-construction-dependent` and flag `structural-term-cognate` in `_constructions`. The default doesn't apply if the specification expressly defines the term or a Markman (claim construction) order forecloses the ambiguity. The skill reasons that these terms are the most commonly disputed at Markman, so presuming a clean literal read under-flags risk. The attorney can demote the row to `literal` once an order or a specification definition forecloses the ambiguity.